`archive` is the Claude Admin API method that retires a workspace. It is spelled `client.beta.organization.workspaces.archive` in the Python SDK and `ant beta:organization:workspaces archive` in the `ant` CLI, and it acts on the resource at `/v1/organizations/workspaces`. The SDK accessor has four more methods: `create`, `retrieve`, `list` and `update`. The CLI group lists `create`, `list` and `update` beside `archive`, without `retrieve`.